**Decision guide: which output to ask Claude for when file creation is on**

Claude's code execution and file creation feature, available on all plans (Free, Pro, Max, Ultra, Team and Enterprise), gives you several kinds of output. These questions narrow the choice.

**Has Claude used your linked accounts in Personal Finance in this chat?**
Ask this first, because it can restrict the other options. After Claude uses those accounts, running code, creating Word, Excel, PowerPoint or PDF files, and publishing an artifact may not be possible in that chat. Choose a plain text file, such as .csv, .md or .html, or ask Claude to display text and tables directly in the conversation. Claude can produce both in a chat that uses linked accounts.

**Do you want an app, a diagram or a vector graphic?**
Request an artifact. Turning on file creation does not remove artifacts, so you can still ask for an HTML or React app, a markdown document, a mermaid diagram or an SVG.

**Do you need several related documents?**
Keep the work in one chat. Claude can handle more than one file in a single conversation, which suits a multi-file report or analysis, such as an Excel model with a Word memo and a PowerPoint presentation built from the same CSV.

**Are you working from a phone?**
The device does not rule out files. File creation is supported in Claude for iOS and Claude for Android as well as on the web and in Claude Desktop.